**MCP Logging error codes `-32602` and `-32603`**

`-32602` (Invalid params) is the standard JSON-RPC error with which a Model Context Protocol (MCP) server SHOULD reject a request whose `_meta` carries an `io.modelcontextprotocol/logLevel` value that is not a recognized log level. The recognized levels are `debug`, `info`, `notice`, `warning`, `error`, `critical`, `alert` and `emergency`. A second code, `-32603` (Internal error), is used for internal errors. Both apply to MCP Logging in protocol version `2026-07-28`, where the feature is deprecated.